**Q: CMEK plus Access Transparency on our Claude org. Two logs. Which one do I use for what?**

Use the Access Transparency feed as your per-access record, and use the KMS log as independent confirmation of key usage patterns.

The Access Transparency feed consists of events on your Compliance API Activity Feed, with an `anthropic_access` activity written for each human view of covered content by Anthropic personnel. It answers questions about individual accesses.

The cloud KMS audit log for your customer-managed encryption key (CMEK), meaning CloudTrail, Cloud Audit Logs, or Azure Monitor, shows Anthropic's use of that key. Keys are cached briefly during operation, so a single human read might have no distinct decryption entry. Don't expect the two logs to match line for line.